# Handover note for the PHP catalog service still on Claude Opus 4.5

You are inheriting a PHP service that calls the Messages API on Claude Opus 4.5 and must move to Claude Fable 5.2. Here is what I found before leaving.

Anthropic sorts the extra preparation for older Opus code into four cumulative groups: Claude Opus 4.7, 4.6, 4.5 and 4.1 "or earlier". You apply each group that includes your model. We sit in three of them (4.7, 4.6 and 4.5) and skip the 4.1 group. A service on Claude Opus 4.8 would skip all four, and one on Claude Opus 4.1 would skip none. This note covers the 4.5 and 4.7 items, and the 4.6 items are still open.

**Output shaping.** We use assistant prefills in places, meaning we write the start of Claude's reply ourselves. Turn those into system prompt instructions. Where we send `output_format`, switch to `output_config.format`, which the PHP SDK spells `outputConfig.format`. One exception applies: an organization with customer-managed encryption keys sends neither parameter and validates the JSON in its own code.

**Beta headers to delete:**

```text
effort-2025-11-24
interleaved-thinking-2025-05-14
fine-grained-tool-streaming-2025-05-14
```

The third one needs follow-up. After the header is gone, turn on fine-grained streaming individually for each user-defined tool that needs it. Our hand-written reader for tool input should also give way to a standard JSON parser.

**Instruction updates.** When a merchant changes tone settings mid-chat, we rebuild the whole history with new instructions. For Claude Fable 5.2, send a mid-conversation system message instead. Any context-window beta header comes out in the same change, since both steps apply to Claude Opus 4.7 or earlier.